While cleaning up a museum's visitor-statistics assistant, a developer finds an old opt-in header attached to every request in which Claude runs scripts. He is writing a second service and wonders whether to copy the header over, and whether the first service will break if he leaves it there.

The current versions of the Claude API code execution tool need no `anthropic-beta` header. That holds for all three: `code_execution_20250825`, `code_execution_20260120` and `code_execution_20260521`. His new service can make a plain request with the Python SDK:

```python
client = anthropic.Anthropic()

response = client.messages.create(
    model="claude-opus-5-6",
    max_tokens=4096,
    messages=[{"role": "user", "content": "Use the code execution tool to average [310, 285, 402]"}],
    tools=[{"type": "code_execution_20250825", "name": "code_execution"}],
)
```

The old service can stay as it is, because the legacy code execution beta headers remain valid opt-ins.